**What does `anthropic.messages.batches.list` actually hand back in Ruby, and where are the batches inside it?**

With the Anthropic Ruby SDK you get a page object, and its items are in `data`. The first batch is `page.data[0]`, so its ID is `page.data[0].id`. To move through the pages manually, process `data`, stop when `next_page?` is false, and otherwise replace `page` with `page.next_page`:

```ruby
anthropic = Anthropic::Client.new
page = anthropic.messages.batches.list(limit: 20)

puts(page.data[0].id)

loop do
  page.data&.each { |batch| puts(batch.id) }
  break unless page.next_page?
  page = page.next_page
end
```

If you don't need page-level control, `page.auto_paging_each` fetches the following pages for you.